Priya, a QA engineer on Windows, removed a Claude Code plugin from her test-automation project. The `claude plugin uninstall` command reported success, yet `claude plugin list` and the `/plugin` panel still showed the plugin.

This can happen on Windows after an uninstall at project or local scope. The file `installed_plugins.json`, which records plugin installs, held two records of the plugin for the same project folder, each spelling the folder's path differently. One uninstall removes only one of them.

To check whether this is her case, Priya runs this in her shell:

```shell
claude plugin list --json
```

The plugin's remaining row has a `projectPath` that spells the folder differently from where she ran the uninstall, such as `c:\work\app` for `C:\work\app`. Repeating the same uninstall with the same `--scope` from the same folder removes that second record; versions before v2.1.295 need `claude update` first.